**Q: Brand Voice plugin: how many features, and what do I type?**

Tribe AI's Brand Voice plugin for Claude Cowork has three features, and each one has its own slash command:

```
/brand-voice:discover-brand
/brand-voice:generate-guidelines
/brand-voice:enforce-voice
```

`/brand-voice:discover-brand` runs Brand Discovery, which searches connected platforms for brand materials. `/brand-voice:generate-guidelines` runs Guideline Generation, which synthesizes those materials into guidelines a language model can follow. `/brand-voice:enforce-voice` runs Brand Voice Enforcement, which writes content such as sales emails and proposals against the guidelines. All three commands share the `brand-voice:` prefix, and the README's quick start uses them in the order shown above.